**Q: `node` gives me version 22 in my Claude Code cloud session. My project needs 24. Options?**

Both versions are installed in Claude Code cloud sessions: Node.js 22 is the default, and Node.js 24 is also on the VM. To use 24, put `/opt/node24/bin` first on `PATH` in the same command as `node`. Claude runs the VM's commands for you, so ask it to run something like this:

```bash
export PATH=/opt/node24/bin:$PATH && node --version
```

The Node.js tooling also includes npm, yarn, pnpm, bun, eslint, prettier, and chromedriver. Be careful with Bun: it is installed, but it has known proxy compatibility issues for package fetching in cloud sessions.